A fleet-maintenance chatbot for a bus operator calls Claude through Amazon Bedrock's `bedrock-runtime`. Mechanics' conversations get long over a shift, and the developer wants to have them summarized at handover. The examples they have seen turn the feature on with a beta header, and it is unclear where that value belongs in their setup.

The feature is on-demand compaction, which returns a signed summary block when a request includes `"compaction": {"type": "summarize"}`. On `bedrock-runtime` it is in beta and is reached through the InvokeModel API. The beta name, `compact-2026-09-04`, is sent in the request body there.

The beta is required on the request that asks for the summary and again on every later request that carries the signed `compaction` block, so the chatbot should include it in both kinds of call.